**`<sp-object-id>` and `--assignee-principal-type ServicePrincipal`**

`<sp-object-id>` is the placeholder for Anthropic's service principal in the role assignment for Claude CMEK (customer-managed encryption keys) on Azure Key Vault. Its value is the `id` field printed by this command:

```bash
az ad sp create --id 8635ae1a-3e5d-44e8-a4ed-e0f614466f87
```

In `az role assignment create`, the value goes with a second flag, and together they name the assignee:

```bash
  --assignee-object-id <sp-object-id> \
  --assignee-principal-type ServicePrincipal \
```

When creation fails with an "already exists" error, `az ad sp show --id 8635ae1a-3e5d-44e8-a4ed-e0f614466f87 --query id -o tsv` returns the `id` instead.